A solutions architect sketching a legal review pipeline wants her document-reading helper to hand part of its job to a helper of its own. She needs to know whether that nesting is possible.

The managed-agent cookbooks in Anthropic's anthropics/claude-for-legal repository say it is not. `callable_agents`, the field for multi-agent delegation, is a research preview that supports one delegation level: an orchestrator can call workers, but workers cannot call further subagents. In a manifest, she lists each worker by file, and the deploy script resolves the entry to the created agent:

```
callable_agents: [{manifest: ./subagents/x.yaml}]
```

becomes

```
callable_agents: [{type: agent, id: <created-id>, version: latest}]
```

Her design therefore has to stay flat, with every worker listed under the orchestrator and called by it directly.